**How every open client sees a state change in the email agent demo**

Suppose two clients are connected to the email agent demo from `anthropics/claude-agent-sdk-demos` and both show a React component for tracked packages. Under the demo's proposed design, an update to that package data reaches both clients at once, because changes to UI state (the stored, structured application data) are broadcast over WebSocket to every connected client. Each component then re-renders by itself. In the UI State and Components Specification, this immediate propagation is the benefit called real-time.